**One of our developers linked her personal GitHub account to our Claude organization. I'm an Owner, but I can't find a way to remove it. What am I missing?**

For a personal account, the usual route runs through its owner: ask her to uninstall the Claude GitHub App from that account.

You get a direct option if your organization limits which accounts can be linked, which is done with the **Only allowed accounts can be linked** setting. In that case, linked personal accounts are visible to you on the Git providers page, and you can unlink them yourself. The page is available on Team and Enterprise plans under **Organization settings > Git providers** (claude.ai/admin-settings/source-control).